**Worked example: mapping one company's Claude usage to Access Transparency**

A company uses Claude in five ways. It has Enterprise Data Controls, so it did not need to request Access Transparency, the capability that records views of its content by Anthropic personnel. The same would hold with Enterprise Frontier Safeguards. On Claude Platform, Claude Platform on AWS and Claude Models on Google Cloud (Anthropic managed), the capability switches on automatically per workspace after certain steps are taken there. This company took those steps in workspace A only.

| Usage | Recorded? | Reason |
|---|---|---|
| Messages API calls in Claude Platform workspace A, using features eligible for zero data retention (ZDR) | Yes | Prompts and responses on ZDR-covered features are covered content. |
| Messages API calls in workspace B | No | A workspace without Access Transparency gets no records. |
| Claude API data in customer-owned storage | No | On Claude Platform, no record exists for that data. |
| A service on Amazon Bedrock | No | The platform is partner-operated. |
| claude.ai Enterprise seats and Cowork | No | Claude for Enterprise and Claude Apps are excluded. |

The Bedrock team relies on that platform's transparency controls, as a team on Claude Models on Google Cloud (Google managed) would. Claude for Work, Claude in Chrome and any Claude Free, Pro, Max or Ultra plan would share the result of the last row.

Workspace B gains coverage if Anthropic enables Access Transparency at the organization level, since that reaches all workspaces. Claude Code sessions also count as covered content on products and platforms that the Surface eligibility table lists as covered.